**Why `cd` doesn't stick inside a Claude Code subagent**

If a subagent runs `cd` in one Bash or PowerShell tool call, the following call doesn't keep that directory change, and the main conversation stays where it was. This is standard behavior for subagents in Claude Code. As for the starting point, when the main conversation's current directory lies within the session's working directories, that is the directory where the subagent begins.